Diego's backend team discusses bugs, deploys and design questions in Slack all day, and he is tired of copying those threads into a separate tool whenever he wants help from an AI agent. Claude Code in Slack fits this situation: it gives engineering teams an agent that works from the team's Slack channels. Claude Academy lists it among the resources for engineering teams building a human-agent team, with the Claude Code in Slack docs as the place to learn more. It pairs with Claude Academy's advice to keep work open and shared by default, since for an agent anything not written down and accessible doesn't exist. Diego's team should post decisions from meetings and DMs on the same day they happen.